Expanding into a second city, a laundromat support bot needs a new workspace wired to the same Amazon S3 bucket. The creation call returns `grant_required`, and the developer wonders whether a half-made workspace needs cleaning up.

It doesn't, because nothing was created. This Admin API code appears on Create Workspace requests that attach a customer-owned bucket under Enterprise Frontier Safeguards (EFS, in beta). If Anthropic approved only specific workspaces, the approval doesn't extend to a new one. The route forward depends on the organization. With Legacy Zero Data Retention (ZDR), contact your Anthropic account team. Without it, take three steps: create the workspace with no bucket, ask the account team to have it approved, and then attach the bucket by updating the workspace with `POST /v1/organizations/workspaces/{workspace_id}`.